**Save to claude.ai after an earlier Claude for M365 store is restored**

**Save to claude.ai** is the Skills menu action in Claude for M365 that stores an uploaded skill in the user's Claude account. It matters right after IT swaps an earlier store back in on Windows. Opening the Office app and the Claude pane then shows the earlier skills and chats, although a third-party platform deployment can leave some chats unlisted. Office can change its storage folder again after a later update, so the user should immediately download the transcripts they need and save every uploaded skill this way, wherever the menu offers the action.